**Q: I still have `CLAUDE_AGENT_ID` in `.env.local` from an older copy of the road trip planner. Could it point my fresh setup at archived resources?**

Not while the lockfile has an entry for that resource. Anthropic's road trip planner app reads the planner, environment and vault IDs from `claude-lock.json` through `src/lib/resources.ts`. `ant apply` writes that file beside `package.json` when setup runs it from the quickstart's directory. `CLAUDE_AGENT_ID` and similar variables in `.env`, `.env.local` or your shell count only where the lockfile has no entry, so IDs left over from an older copy cannot steer the app to archived resources. The setup walkthrough still advises deleting them to avoid confusion.